**Send every open tab, not just the changes (Claude Messages API)**

When describing the browser after a browser toolset member call, list each tab that is open, including ones that didn't change, up to a maximum of 100. A non-empty list needs one and only one tab flagged `active: true`; zero or two active tabs break the rule. An empty list is valid too. The list is the `tabs` array of the `browser_state` block in `tool_result` content.

```json
{"type": "browser_state", "tabs": []}
```